A pull request for a food-truck route planner changes the agent's setup to the block below. The reviewer wants to know what the agent will look like once it merges.

```json
{ "multiagent": { "type": "multiagent_20261001" } }
```

The planner is a Claude Managed Agents agent (beta) on the `coordinator` type, with three listed helper agents and an advisor, a model that it consults for guidance. An update that moves it to `multiagent_20261001` replaces the entire `multiagent` block, and each omitted setting takes its default:

* `advisor`: disabled, so consultations end.
* `subagents.predefined_agents`: empty, so all three helpers are gone.
* `workflows`: enabled, so the agent can start background workflow runs.
* `subagents.inline_agents`: enabled, so it can define subagents itself.

The reviewer should ask for the three agents to be listed again in `subagents.predefined_agents` and for `advisor` to be set to `{"type": "enabled", "model": "..."}`, all within that same update.